Getting from no screening to enforced verdicts on Claude prompts takes more than a running server. The feature has to be allowed for the organization, and the AI security server that evaluates requests has to be set up and tested. Someone must also decide what gets checked and how failures are handled, and enforce the verdicts. Together this work makes up the configuration of Inference hooks, which is limited to Claude Enterprise organizations and to Owners and Primary owners, the only roles with `organization:manage`.